A reasonable possibility that a material misstatement will not be prevented or detected on a timely basis is the test for one category of SOX control deficiency. Either a single deficiency or a combination of them can create that possibility. Claude labels such a case a Material Weakness when following step 6, Document Control Assessment, of the sox-testing skill in the finance plugin from Anthropic's knowledge-work-plugins GitHub repository. The skill supports SOX compliance workflows without offering audit or legal advice.